Two success messages print and then the verification script exits. The developer, who is installing an MCP tunnel in Claude Enterprise for a moving company's dispatch server, considers going ahead since most of the release checked out.

Two is a stop. The cosign script, run with cosign 3 or later, prints one `Verified` line for each artifact whose signature and provenance both pass. There are three artifacts: the Helm chart, `tunnel-gateway` and `tunnel-client`. Count the lines:

- **Three lines:** deploy using exactly those digests. If the company pulls from a private registry, copy the release into it.
- **Fewer than three:** don't deploy the release. The troubleshooting entry "Verification fails" has the fix.

Helm, Argo CD and Docker won't catch the problem later, because they don't check these signatures. Repeat the count before each install or upgrade.